**Lab: assemble a keyless Claude call in GitHub Actions**

Goal: run a Python script that calls the Claude API through Workload Identity Federation (WIF), which exchanges a GitHub identity token for a short-lived Anthropic access token. A service account, federation issuer and federation rule must already exist in the Claude Console.

**Task 1.** Grant the workflow `id-token: write` and `contents: read` under `permissions`.

**Task 2.** Fill in the job environment with your own IDs. The workspace ID is mandatory when the rule covers multiple workspaces.

```yaml
env:
  ANTHROPIC_FEDERATION_RULE_ID: fdrl_...
  ANTHROPIC_ORGANIZATION_ID: 00000000-0000-0000-0000-000000000000
  ANTHROPIC_SERVICE_ACCOUNT_ID: svac_...
  ANTHROPIC_WORKSPACE_ID: wrkspc_...
  ANTHROPIC_IDENTITY_TOKEN_FILE: /tmp/gha-jwt
```

**Task 3.** After checking out the repository, request GitHub's token for Anthropic's audience, then run the script.

```yaml
- name: Fetch GitHub OIDC token
  run: |
    curl -sS -H "Authorization: Bearer $ACTIONS_ID_TOKEN_REQUEST_TOKEN" \
      "$ACTIONS_ID_TOKEN_REQUEST_URL&audience=https://api.anthropic.com" \
      | jq -r .value > "$ANTHROPIC_IDENTITY_TOKEN_FILE"
- name: Run your script
  run: |
    pip install anthropic
    python your_script.py
```

**Task 4.** Write `your_script.py`. The Anthropic Python SDK client reads all five variables, so the script holds no API key and no token logic.

```python
import anthropic

client = anthropic.Anthropic()
message = client.messages.create(
    model="claude-opus-5-6",
    max_tokens=1024,
    messages=[{"role": "user", "content": "Hello, Claude"}],
)
```

**Extension.** Suppose the script grows to run longer than the Anthropic access token lasts. The SDK then needs a current GitHub token, and `ACTIONS_ID_TOKEN_REQUEST_URL` can supply one throughout the job. Choose among repeating the fetch periodically, looping it in the background, or giving the SDK a token provider that calls the URL directly instead of using the file. That last choice is unavailable in Java.